**I timed a tweak on a single Claude API request and it was faster. Is that enough to keep it?**

It's a legitimate first measurement, but it isn't the last word. When you weigh many latency changes on an eval, you measure each single change by the cheapest route that can see it, which may be timing one request or sizing the effect from logs. Those two routes show seconds only and say nothing about quality. A change measured that way still has to meet the eval once. That can happen inside a combination (a set of changes switched on together) or in the later step where each kept change is removed once from the result.